A software holding company screens acquisition targets with an internal tool. Its analysts have their own discounted cash flow (DCF) procedure, already uploaded for Claude, but they want an Excel workbook. The developer is about to write spreadsheet-generation code by hand.

Anthropic's pre-built Excel Agent Skill, `xlsx`, can share a request with the company's custom DCF Skill. Skills are folders of instructions, scripts and resources, and both kinds use the same `container` structure in the Claude API's Messages requests. In Python:

```python
client = anthropic.Anthropic()

dcf_skill_id = "skill_01AbCdEfGhIjKlMnOpQrStUv"

response = client.messages.create(
    model="claude-opus-5-6",
    max_tokens=4096,
    container={
        "skills": [
            {"type": "anthropic", "skill_id": "xlsx", "version": "latest"},
            {"type": "custom", "skill_id": dcf_skill_id, "version": "latest"},
        ]
    },
    messages=[
        {
            "role": "user",
            "content": "Build a DCF valuation model for a SaaS company",
        }
    ],
    tools=[{"type": "code_execution_20250825", "name": "code_execution"}],
)
```

Here `dcf_skill_id` is the ID returned when the custom Skill was created. Both Skills require the code execution tool.